**Helm bailed out complaining about a conflict on `.spec.replicas` while I was switching our sandboxes over to the egress gateway. Did I break the self-hosted Claude Managed Agents install?**

That conflict has a short fix. Scale the dispatcher deployment to one replica, then repeat the same upgrade:

```bash
kubectl -n cma scale deployment cma-dispatcher --replicas=1
helm upgrade cma kubernetes/chart --namespace cma -f cma-values.yaml --wait
```

The second line is the normal way to apply the sandbox-side gateway settings on Kubernetes, meaning the `egress.mode: gateway` value and the `egress.gateway` block in `cma-values.yaml`. Run it from the top directory of the installed release's archive. The scale command is needed only when the upgrade stops on that `.spec.replicas` conflict.